**Design note: verify a baseline before adding a layer**

An API project grows in layers. A layer might be a tool, a data source, or a Model Context Protocol (MCP) server. Claude Academy's course "Building with the Claude API" recommends a fixed routine for this growth: whenever a layer is added, put one question with a known answer to the running system before starting on the next layer. The reasoning is that debugging needs a reference point, and only a baseline that has been verified can serve as one.

How much checking is appropriate depends on what a mistake would cost. The course's MCP project, a command-line chatbot for working with documents, illustrates the comparison. Every later lesson is built on the starter setup, so a broken setup damages all of them. The check that guards against this takes two questions.

The first question is "what's 1+1?", or any other that can be judged on sight. The learner confirms that the reply is 2 and does not treat the appearance of output as success. Passing this test establishes that the API key, the dependencies and the chat loop work.

The second is along the lines of "what do the documents say?". It has a different purpose. The starter project does not yet contain the document tools, so the reply necessarily comes from the model alone. Seeing that reply helps the learner distinguish an answer produced through a tool from one produced directly by the model, and marks the work that the MCP server will own once it exists.